"The AI investment firm," a guide from Anthropic, locates an investment firm's existing edge in three places: its proprietary data, its house methods and the judgment of its senior people. The limit it identifies is time, since senior people have only so many hours. According to the guide, once they write down how they work, Claude can apply their methods to more names, deals and decisions than they could cover alone, and it can draw on more sources for each one.